The dsar-response skill in Anthropic's claude-for-legal privacy-legal plugin gives advice on the timing of extensions for Data Subject Access Requests (DSARs). When an extension is going to be needed, the "we need more time" notice should be sent to the requester well before the first deadline. The reason the skill gives is short: "Day-of extensions look bad."